**Measuring how often a plugin was invoked**

Sometimes the question about a plugin is volume of use and not the number of people involved: how many times was it invoked on a given day? The Claude API's organization analytics answers with a plain number of invocations for the requested day, reported on the plugin's row. Distinct-user figures sit in separate fields. To read the invocation total, call Get Plugin Usage at `/v1/organizations/analytics/plugins` and look at `invocation_count`.